Marisol runs a one-lawyer landlord/tenant practice and is setting up Anthropic's claude-for-legal litigation-legal plugin. She has described her caseload and fees, and she wonders what Claude will ask about the day-to-day running of her office.

The plugin's `/cold-start-interview` skill, a setup interview that writes a practice profile for later skills to use, handles this in Section S3 of its solo path, titled Office management and landscape. Claude asks about seven topics: statute of limitations tracking, case management software, document storage, frequent fora (the courts she actually appears in), frequent adverse parties or counsel, her bench of co-counsel and referral attorneys, and conflicts clearance. The skill tells Claude to skip any question whose answer is obvious from earlier context, so if Marisol has already made clear where her documents live, Claude should not ask again.